For initializing the Zoom SDK, joining a session and leaving it from managed code, the example wrapper in the Zoom plugin's "SDK Wrappers and GUI Integration" guide (Anthropic's knowledge-work-plugins repository) declares these C++/CLI methods:

```cpp
bool Initialize(String^ sdkDllPath);
bool JoinSession(String^ sessionName, String^ token, String^ userName);
void LeaveSession();
```

They belong to a single shared object, built by `static ZoomSDKManager^ m_Instance = gcnew ZoomSDKManager;` and returned by a static `Instance` property. The class lives in the `ZoomVideoSDK::Wrapper` namespace, where its declaration reads `public ref class ZoomSDKManager sealed`.